When a bar candidate's wrong answers cluster on one sub-topic, such as three of five Evidence questions missed and all of them on hearsay exceptions, that cluster is a pattern worth naming and drilling directly. To find it, Claude is told to keep counting misses by subject, by sub-topic and by the wrong-answer trap involved, then report the pattern after the session and suggest work on that specific sub-topic. These instructions come from the bar-prep-questions skill in the law-student plugin of Anthropic's claude-for-legal repository on GitHub.